Before a sales call, a rep usually wants background on the account, some research on who will be attending, and a proposed agenda for the conversation. Claude Cowork puts those three pieces together through the Sales plugin, and the skill to use for it is `/call-prep`. For reviewing deals across the pipeline instead of one upcoming call, that plugin offers `/pipeline-review`.